A deployment object is what the Claude API's Create Deployment endpoint (`POST /v1/deployments`, Managed Agents beta) returns with status 200. It has `"type": "deployment"` and an `id` that begins with `depl_`, such as `depl_011CZkZcDH3vPqd7xnEfwTai`. The example response also includes `agent`, `archived_at`, `async_tools`, `created_at`, `description`, `environment_id`, `initial_events`, `metadata`, `name`, `paused_reason`, `resources`, `schedule`, `status`, `updated_at`, `vault_ids` and `budget`.